**Users of our tutoring app stay in a single chat for weeks, and we deploy Claude through Microsoft Foundry on Azure hosting. What should we pick if we want old turns summarized for us?**

Choose a model that supports threshold compaction, where the API summarizes older context on its own when input tokens reach a threshold you set. Microsoft Foundry (hosted on Azure) offers it in beta through the Messages API on three Opus models (Claude Opus 5.5, Claude Opus 5, Claude Opus 4.8), three Sonnet models (Claude Sonnet 5.6, Claude Sonnet 5.5, Claude Sonnet 5) and Claude Haiku 5.5. Opt in with a `compact_20260112` edit in `context_management.edits` and the beta header `compact-2026-01-12`.